Yusuf is sketching the database for an app that other people connect to their Zoom accounts, and he wants to know how long each stored credential stays usable. He has heard "90 days" and is tempted to write it in as a constant.

In Zoom User Authorization OAuth, the flow where users authorize an app to act on their behalf, the app receives two tokens. The access token, sent on API requests, lasts 1 hour. The refresh token, used to renew access, has a lifetime that varies. The OAuth flows guide in the Zoom plugin, a partner-built Claude plugin in anthropics/knowledge-work-plugins, says about 90 days is common for some user-based flows, and it warns that this should be treated as changeable behavior. For Yusuf, the 1-hour figure describes the access token, while 90 days is a common value and not a guarantee.